**Deprecation of the Admin API token rotation endpoint**

`POST /v1/organizations/tunnels/{tunnel_id}/rotate_token`, the beta Claude Admin API endpoint that issues a fresh token for an MCP tunnel, is marked deprecated. Its successor is `/v1/tunnels` on the Claude API. The old endpoint has not been removed yet, but it will be removed after a migration window, so integrations that call it can rely on it only until that window closes.